`mcp__ide__executeCode`, the Claude Code tool that runs Python in the active Jupyter notebook through VS Code's `ide` MCP server, can't run anything silently. Each call follows two steps. First, the code appears as a new cell at the end of the active notebook. Second, a VS Code Quick Pick menu asks you to select **Execute** or **Cancel**. Nothing runs if you cancel or press `Esc`.